`--server-card` in the MCP Inspector CLI takes its target from a Server Card, the JSON document that describes a remote MCP server. The card's remote replaces `--server-url` and the positional target, so the flag can't be combined with either. It is also incompatible with `--server`, `--config`, `--catalog`, and any method that makes no connection (`servers/*` and `server-card/check`). A valid command looks like this:

```bash
mcp-inspector --cli --server-card https://example.com/mcp/server-card --method tools/list
```